**The Near Completion review in doc-coauthoring**

Near Completion is a checkpoint in Anthropic's doc-coauthoring skill, a guided workflow for writing proposals, specs and similar documents with Claude, published in the anthropics/skills GitHub repository. It applies once 80% or more of the document's sections are done. Claude is told to announce that it will re-read the entire document, do so, and give feedback. It checks four things: flow and consistency across sections, redundancy or contradictions, anything that feels like "slop" or generic filler, and whether every sentence carries weight.